**Q: The Safety Cases sample code builds its client with an admin key. We only reach Claude through our cloud provider, so can I run it unchanged?**

No, it needs two substitutions. Samples for the beta Safety Cases API send Claude API credentials to `https://api.anthropic.com`, as this Python line does:

```python
client = anthropic.Anthropic(api_key=os.environ["ANTHROPIC_ADMIN_KEY"])
```

On Claude Platform on AWS or Claude Models on Google Cloud (Anthropic managed), replace both the credentials and the base URL with your own in every sample. AWS callers use AWS credentials and any region's base URL. Google Cloud callers use Google Cloud credentials and the base URL without the workspace.

To check the result on either platform, list your Safety Cases. A 200 response confirms that you can list them, even if no cases come back.